# Case study: rolling out the local Microsoft 365 connector to Windows laptops

An IT team deployed the local Microsoft 365 connector in Claude Desktop on 3P, which signs users in to Microsoft Entra on the device. The plan was brokered sign-in through the OS identity broker, whose tokens carry the device identity claim. Four problems surfaced.

The first pilot user saw a browser window where the system account picker should have appeared. On Windows, that points to one of two things: the device is neither Entra-joined nor Entra-registered, or the `microsoftAuthBroker` key is set to `disabled`. (A Mac has a different list: no Company Portal, no SSO configuration profile, or an unregistered broker redirect URI.) This laptop had never been registered.

That user also hit `AADSTS53003`, blocked by Conditional Access. The tenant's device-compliance policy was evaluating a sign-in without a device claim. The team met the Windows brokered sign-in requirements and then restarted Claude Desktop.

Brokered requests next failed with `AADSTS7000218`, which says the request body must contain client_assertion or client_secret. On the local-mode app, the Entra registration dedicated to the connector, **Allow public client flows** was set to No, so brokered token requests were being classified as confidential. Setting it to **Yes** was the fix.

Finally, a branch office reported "Couldn’t reach login.microsoftonline.com through your organization’s proxy". The message concerns the proxy that the `egressProxyPacUrl` script names for that host, and it has four possible causes: the proxy is unreachable, it blocks the host, it demands a sign-in, or its certificate isn't trusted by the connector. The team could repair the proxy or make the script bypass it, and it chose to unblock the host.